The uplift path in Anthropic's code-modernization plugin for Claude Code, used to move code to a newer version of the same technology, can be shorter than the full sequence. Because a version move keeps the code, it can skip `extract-rules` and `review`, so `preflight`, `assess`, `uplift`, `verify` is a complete path. For a large system, `map` and `brief` add the unit order and an approved phased plan. If the delta catalog (the list of things the newer version breaks that this code uses) shows the "uplift" would rewrite most of the code, the command says so and points to `transform`.